**Countdown marker: server-injected, different on each request**

The countdown marker is how a task budget reaches Claude: it shows the tokens left in the current agentic loop. Task budgets are a Messages API beta (header `task-budgets-2026-03-13`) on supported models such as Claude Opus 5.6. The server injects the marker on each request; the client does not write it. As far as prompt caching is concerned, the marker does not match across requests. Caching is preserved by setting `task_budget` once and not mutating it in client code.